Two roles, Console Admin and a listing-managing role, must belong to a single Claude account before you can find a connector in the Claude Console and request review of sign-up from your connector (Signing in with Claude beta). Admin applies to the Console organization. The other role applies to the claude.ai organization that owns the listing. On a Team or Enterprise plan, use an Owner or Primary owner for it. The claude.ai Admin role can't manage listings, and a custom role might not work.